# Helm and Docker Compose compared: network errors in an MCP tunnel proxy

A Claude Enterprise MCP tunnel can be deployed with Helm on Kubernetes or with Docker Compose on a Linux host. The proxy, which connects to your MCP servers, logs the same network errors on both, but some checks differ. On a research preview tunnel in claude.ai, this comparison requires release 3.0.0 or later.

| Log message | Helm | Docker Compose |
| --- | --- | --- |
| `upstream connection failed`, `DNS lookup failed` | Test from the proxy's pod | Test from the proxy's container |
| `IP validation failed` | Resolve the name from a pod in the cluster | Resolve the name on the proxy's host |

**What both share.** For the first row, examine the host and port in the route, DNS, and every firewall or network policy. For the second, look up the MCP server's hostname:

```bash
dig +short docs-mcp.example.corp
```

IP validation stays enabled on either platform. Allowing another address range is the remedy, and it's appropriate only after you confirm that the returned address is legitimate.

**What only Helm adds.** If the chart's egress policy is on, the unreachable server also belongs in the top-level value `networkPolicy.egress.mcpServers`. Look at the list before you edit it. A default rule admits all pods in the release's namespace until the first entry exists. Adding one server to an empty list removes that rule, so list your remaining servers too, then apply the change.

Argo CD and `kubectl apply` installs, including Kustomize, use the Helm column wherever the tool has no instructions of its own.